`@zoom/meetingsdk` is the npm package for the Zoom Meeting SDK for Web, and installing it through npm is the method the Zoom plugin's `zoom-meeting-sdk-web` skill recommends. After installation, each view has its own import: Client View (full-page) uses a named import from the package root, and Component View (embeddable) uses a default import from the `/embedded` path.

```bash
npm install @zoom/meetingsdk --save
```

```javascript
// Client View
import { ZoomMtg } from '@zoom/meetingsdk';

// Component View
import ZoomMtgEmbedded from '@zoom/meetingsdk/embedded';
```